`find_one_by` is an optional nested attribute of the `anthropic_beta_bedrock_memory` data source in the Anthropic Terraform provider. It has three fields, `depth`, `path_prefix` and `view`, none of them required. The nested `view` accepts "basic" or "full". Its default is `basic`, which sets each memory's `content` to `null`, and under `full` a page holds at most 20 items.

```hcl
data "anthropic_beta_bedrock_memory" "example" {
  memory_store_id = "memstore_..."
  find_one_by = {
    path_prefix = "/notes/"
    depth       = 1
    view        = "full"
  }
}
```